The Python SDK request below sets French as the response language using only a system prompt, with nothing in the call that switches a language feature on:

```python
client = anthropic.Anthropic()

message = client.messages.create(
    model="claude-opus-5-6",
    max_tokens=1024,
    system="Always respond in French, regardless of the language the user writes in.",
    messages=[{"role": "user", "content": "How do I reset my password?"}],
)

print(message.content)
```

No switch is needed, because Claude's multilingual support, its ability to read and write many languages, is marked "always on" for the Messages API used in this call. Managed Agents carries the same "always on" status.